**`--ready-idle-counts-as-idle`**

`--ready-idle-counts-as-idle` is a flag for the Claude Code self-hosted runner, added in version 2.1.359 on January 5, 2027. It changes the treatment of a session that was re-opened with nothing to run. With the flag, the runner keeps such a session until `--release-idle-session-min`. Without it, the session is released at `--startup-timeout-min`.

```
--ready-idle-counts-as-idle
```